# Troubleshooting Claude Managed Agents sandboxes on Kubernetes

These entries cover the self-hosted sandboxes of Claude Managed Agents installed with the `cma-sandboxes` Helm chart, which runs one gVisor pod per session. Each symptom traces back to a known gap of the recipe.

## The worker refuses to start

**Likely cause:** the image was built with an `ANT_VERSION` older than 1.32.0. The worker needs the `ant` CLI at version 1.32.0 or later. An older version still builds an image, so the fault shows up only when the worker tries to start.

**Fix:** rebuild with 1.32.0 or a later release. The Dockerfile at `sandboxes/image/Dockerfile` in the anthropic-cli repository already pins a release that meets the minimum, so check whether the build changed that value.

## A program cannot open a TLS connection to one particular service

**Likely cause:** the service's certificate chain ends only at a root certificate that the image lacks. Both of the recipe's images omit four roots from their trust store:

- emSign ECC Root CA - G3
- emSign Root CA - C1
- emSign ECC Root CA - C3
- AAA Certificate Services

**Check:** find the root at which the service's chain ends and compare it with this list. The failure applies to programs that read the image's trust store, and to services whose chain ends only at one of these four roots.

## A sandbox was dropped in the middle of a session

**Likely cause:** the session token expired. A session token has a limited life, and the server drops a sandbox that is still running a session when that life ends.

**What follows:** the next message sent to the session queues new work.